**Q: Our contracts team keeps pinging the GC at the end of the day asking who has to sign off on things. Does Anthropic's legal repo have anything for that?**

Yes. The escalation-flagger skill handles this. It belongs to the commercial-legal plugin, titled the Commercial Counsel Plugin, in the GitHub repository anthropics/claude-for-legal. Given a contract issue, the skill matches it against your team's written escalation matrix, which is the table of who can approve what and who it goes to next. It names the right approver and drafts the message requesting approval. Its stated purpose is to spare the lawyer from writing "hey do you have a sec" messages at 5pm. The matrix lives in the team's practice profile, `~/.claude/plugins/config/claude-for-legal/commercial-legal/CLAUDE.md`.